**Somebody changed a team's cap months ago and nobody remembers who. How far back does the gateway's history of those changes go?**

By default it goes back 365 days. The Claude apps gateway records the spend-limit mutation trail in its `admin_audit` table, and the `admin.audit_retention_days` setting controls how long it's retained. An hourly sweep enforces that window. To read the trail, use the admin API's `/audit` endpoint, which reports who changed which cap, with before and after snapshots, newest first. It returns 100 events per page by default. For older entries, pass the numeric `id` of the last event on the previous page as the `after_id` parameter.